An invalid address, for a Claude API telemetry destination (beta, for OpenTelemetry export), is one of two things. Either the DNS answer says the endpoint's hostname doesn't exist or has no address, or the address is not publicly routable or is reserved, such as a loopback, link-local, private-network or cloud-metadata address. The API does not connect to such an address, and it retries the delivery a bounded number of times. A timeout or server failure of the DNS lookup is a temporary DNS failure, not an invalid address.